A wealth manager is choosing a market data connection for her team's use of Claude. Some colleagues only want to check a share price between meetings, while others build valuation models that take many steps. She asks whether one tool is meant for both kinds of work.

According to its Claude marketplace listing, the Alpha Vantage MCP Server is intended for that whole range. The listing says it is "Built for portfolio analysis, valuation modeling, quantitative research, and agentic workflows, from quick ticker lookups to multi-step financial analysis." The colleague checking a price falls under quick ticker lookups, and the colleague building a model falls under valuation modeling and multi-step financial analysis. Portfolio analysis, the first use named, matches her own daily work with client holdings. She can add the server through the listing's "Add to Claude" link.